An AI moderator for interviews and PowerPoint generation from reports were under exploration when Anthropic wrote its case study on Quillit, the qualitative research product developed by Civicom. Both ideas accompanied a broader plan stated at that time, which was for Quillit to apply Claude to streamlining the whole research lifecycle.